How many cache markers are left for later turns? The developer of a flight-school study agent put one on the system prompt and one on the tool definitions in the opening request, and figures that both slots free up afterwards, because later requests omit those parts.

They don't free up. The agent uses message threads, a Messages API beta (header `message-threads-2026-08-12`) in which a create request sends everything and continue requests send only new messages, leaving out `system` and `tools`. A request with `thread` allows at most 4 `cache_control` breakpoints, and the create request's breakpoints on `system` and `tools` count again on every continue request.

For this agent, each continue request starts with two breakpoints used. A top-level `cache_control` makes three, leaving at most one more. A fifth returns a 400 `thread_unsupported_request`. Those breakpoints can't be removed once sent, so a different layout requires a new thread.